An agent built on the Claude Agent SDK can have its file changes reversed while its conversation stays exactly as it was. History and context are preserved, and only the files on disk return to a previous state. That is the behavior of the file checkpointing rewind method, named `rewind_files()` in Python and `rewindFiles()` in TypeScript. An app that expects this call to roll back the dialogue too will find the conversation unchanged.